**A university changes cloud contracts mid-project**

A university's course-catalogue chatbot lets Claude call a function that checks seat availability. Halfway through the build, procurement says the hosting may shift from Amazon Bedrock to Microsoft Foundry or Google Cloud. The developer asks whether function calling is still experimental on any of them.

Defining tools, meaning describing a function to Claude with a name, a description and a JSON Schema for its inputs, has stable status on each of these platforms:

- Claude API
- Amazon Bedrock
- Amazon Bedrock (bedrock-runtime)
- Claude Platform on AWS
- Claude Models on Google Cloud (Anthropic managed)
- Claude Models on Google Cloud (Google managed)
- Microsoft Foundry

Every option procurement named is covered. To get started with the seat-check definition, the developer needs a Claude API key and a working SDK or cURL setup, along with familiarity with the tool use overview.